The raw data flow in the Zoom Video SDK for Windows has three steps, as laid out in the Zoom plugin's Raw Video Capture example. First, the application calls `GetVideoPipe()` and then `subscribe(resolution, delegate)` on the pipe it gets back. Second, each frame arrives in the delegate's `onRawDataFrameReceived(YUVRawDataI420*)` callback. Third, the code processes the frame through `GetYBuffer()`, `GetUBuffer()` and `GetVBuffer()`, which return the Y, U and V planes of the YUV420 image.